A user asks Claude, "What risks does this company face?" about a long financial report. The application behind the question does not send the whole report. It searches the report's pre-split chunks, locates the "Risk Factors" chunk, and includes only that section in Claude's prompt. Matching a question to a chunk and sending just the match is Retrieval Augmented Generation (RAG) in action.